**My Claude Desktop failed to start a few times in a row, and now it pauses before trying again. I remember it retrying instantly. Is something broken?**

That pause is intentional. Claude Desktop v2.110.0, released on 2026-09-15, changed crash recovery so that the app waits progressively longer between retries, where earlier versions retried immediately. The same release reworked the error screen that appears after repeated crashes or failed starts: it began saying what happened and offering a Restart Claude button. If you reach that screen, read the explanation it gives and use Restart Claude when you want to start the app again.